# `max_tokens: 0` is not valid inside a Message Batch

`max_tokens: 0` is the setting used for cache pre-warming with Claude's prompt caching, and the Message Batches API does not support it. Each request in a Message Batch needs a `max_tokens` value of `1` or more, and `0` returns a validation error. The reasoning is about timing: an ephemeral cache entry written while the batch is processing would likely expire before the follow-up request runs.